**Four misconceptions about managing agent memory from the host**

Claude Managed Agents memory stores, in public beta under the SDK-set `agent-memory-2026-07-22` header, hold text files (memories) that persist from one agent session to the next. The code below is Python, with `store` an existing memory store.

*"Only a running agent can change what is in the store."* Your own code can too. The host-side methods under `client.beta.memory_stores.memories`, including `list`, `retrieve`, `create` and `update`, serve review workflows, the correction of bad memories, and seeding a store out-of-band.

*"Every method starts with the store ID."* That holds for `list` and `create`. With `retrieve` and `update`, the memory's `mem_...` ID leads and the store follows as a keyword:

```python
entries = client.beta.memory_stores.memories.list(store.id, path_prefix="/notes/")
mem = client.beta.memory_stores.memories.retrieve(memory_id, memory_store_id=store.id)
```

*"The trailing slash on a prefix is cosmetic."* The slash makes `path_prefix` select one folder. `"/notes/"` matches `/notes/a.md` without also matching `/notes_backup/old.md`. To limit how far down the tree a listing walks, `list` has a separate parameter, `depth`.

*"There are several kinds of precondition to choose from."* `memories.update` supports exactly one, `content_sha256`, which compares a hash of the memory's content. Its purpose is to let you read a memory, edit the text and write it back without wiping out a change that another writer made in the meantime:

```python
client.beta.memory_stores.memories.update(
    mem.id,
    memory_store_id=store.id,
    content="Standup moved to Tuesdays.",
    precondition={"type": "content_sha256", "content_sha256": mem.content_sha256},
)
```

When the hash does not match, the call fails with `409` (`memory_precondition_failed_error`), and the caller re-reads before retrying. Whichever method writes the text, keep credentials, API keys and tokens out of it, because memories are returned verbatim into later sessions.